A tool result has two layers, the enclosing `tool_result` block and the content blocks inside it, and Go code controls only the inner layer when it uses the beta tool runner of the Claude API's Go SDK. The enclosing block has no modification hook. The inner blocks come from your handler function, so prompt caching is requested there by setting `cache_control`, written in Go as `CacheControl`. `SearchDocumentsInput` is your own input struct with a `Query` field.

```go
searchDocuments, err := toolrunner.NewBetaToolFromJSONSchema(
	"search_documents",
	"Search documents for relevant information.",
	func(ctx context.Context, input SearchDocumentsInput) (anthropic.BetaToolResultBlockParamContentUnion, error) {
		return anthropic.BetaToolResultBlockParamContentUnion{
			OfText: &anthropic.BetaTextBlockParam{
				Text:         fmt.Sprintf("Found 3 documents matching: %s", input.Query),
				CacheControl: anthropic.NewBetaCacheControlEphemeralParam(),
			},
		}, nil
	},
)
```